Debugging a subagent whose report mentions a command it could not execute may turn up nothing on the primary thread. In a Claude Managed Agents (beta) multiagent session, that silence is expected when the server refused the call under the `auto` tool permission. The subagent carried on after the refusal, and no copy of the event reached the primary thread. To see the refused call together with its error tool result, read the stream of that particular subagent's thread.